**Q: I need a production sign-off step in Claude Code that a human has to start and confirm. Is there a template for that kind of slash command?**

The "Manual-Only Command" in the frontmatter reference of the plugin-dev plugin's command-development skill fits. It sets `disable-model-invocation: true` so only a user can invoke it, takes a `[deployment-id]` argument, and limits tools to `Bash(gh:*)`. An HTML comment explains that human judgment is required, `$1` is passed into an inline bash call, and the user types "APPROVED" to confirm.

```markdown
---
description: Approve production deployment
argument-hint: [deployment-id]
disable-model-invocation: true
allowed-tools: Bash(gh:*)
---

<!--
MANUAL APPROVAL REQUIRED
This command requires human judgment and cannot be automated.
-->

Review deployment $1 for production approval:

Deployment details: !`gh api /deployments/$1`

Verify:
- All tests passed
- Security scan clean
- Stakeholder approval
- Rollback plan ready

Type "APPROVED" to confirm deployment.
```